**Sandbox from the SSH host's managed settings**

This Claude Desktop check covers policies with no sandbox, meaning that `allowedEgressHosts` contains `*` and `allowedWorkspaceFolders` is unset. In that case, Claude Desktop 4.16336.0 or later reports a sandbox that the SSH host's Claude Code managed settings turn on but that isn't running. It skips the check on a locally configured device, where neither device management, the Enterprise Admin Console, nor a bootstrap server delivers the configuration. A profile of only app-behavior keys doesn't count as delivering it.